A city parks department has an agent that prepares event permits, and a supervisor must okay certain steps. Nobody watches the console during the day, so the developer built a timer job that checks on the agent again and again to see whether it has stalled. Claude Managed Agents (beta) offers a direct alternative: an application can subscribe to webhooks to receive a notification when a session pauses for input.

A typical pause is a tool call whose `evaluated_permission` is `ask`, meaning that it waits for approval. The permit app can alert the supervisor when the notification comes, then answer with a `user.tool_confirmation` event. In a session with async tools, other work can continue while a call waits, so the app should answer there when the call's tool-use event arrives.